# Questions and answers: List Memories on Google Cloud (Anthropic managed)

List Memories is the beta endpoint that lists the memories, text documents stored at paths, in a memory store.

**What does the call look like on Google Cloud (Anthropic managed)?** It goes to `claude.googleapis.com`, with the project and workspace ID in the URL and an access token from `gcloud` as the bearer credential. This version lists the direct children of `/projects/`:

```bash
curl "https://claude.googleapis.com/v1/projects/$ANTHROPIC_GOOGLE_CLOUD_PROJECT/locations/global/workspaces/$ANTHROPIC_GOOGLE_CLOUD_WORKSPACE_ID/invoke/v1/memory_stores/$MEMORY_STORE_ID/memories?path_prefix=/projects/&depth=1" \
    -H 'anthropic-version: 2026-10-21' \
    -H 'anthropic-beta: agent-memory-2026-07-22' \
    -H "Authorization: Bearer $(gcloud auth application-default print-access-token)"
```

**What does `path_prefix` do?** It narrows the results to memories whose path starts with the given value, such as `/notes/` or `/projects/`. Without it, the whole store is listed.

**Can any text go in the prefix?** Secrets and personally identifiable information must stay out, because the value is part of the request URL.

**The response has an item of type `memory_prefix` with `path` set to `/projects/foo/`. How do I see inside it?** That item is a directory marker for deeper memories. Make another list call with `path_prefix=/projects/foo/`. The marker's `path` comes with its trailing `/`, so it can be passed on unchanged.

**The listed memories have `content` set to `null`. Can I still tell whether one changed?** Yes. The default `view=basic` leaves out the text, but `content_size_bytes` and `content_sha256` are always filled in. Compare them with the values from an earlier listing to spot a change without fetching the content.